**Q: I just installed the product-legal plugin from anthropics/claude-for-legal. What is the `cold-start-interview` skill for, and when should I run it?**

It is the setup step for `product-legal`, the product counsel plugin in Anthropic's GitHub repository anthropics/claude-for-legal. The skill connects to your launch tracker, reads your past launch reviews and learns your company's risk calibration, meaning what your company blocks at launch and what it lets ship.

Three situations call for it: a fresh install, onboarding product counsel, and a plugin config that still has placeholders in it. Since you have just installed the plugin, the first case applies, so run it now.